Sofia is a front-end developer who thinks in rows and columns. She wants to lay out labels side by side inside a Claude Code panel and had been planning to pad strings with spaces by hand.

A Claude Code mod offers layout elements instead. Inside the `ui.render` hook, `$.ui.resolve(e)` returns the elements the current app can draw, such as `Box`, `Text` and `Button`. The hook returns an element tree, for example a `Box` that holds other boxes, text and buttons. `Box` accepts props including `flexDirection` (`'row'` or `'column'`), `columnGap` and `children`, while `Text` takes `children`:

```javascript
const { Box, Text, Button } = $.ui.resolve(e)
return Box({
  flexDirection: 'column',
  children: [
    Box({
      flexDirection: 'row',
      columnGap: 2,
      children: [Text({ children: ['Total'] }), Text({ children: ['Count: ' + count] })],
    }),
  ],
})
```

Here `count` is a variable in Sofia's module, and `columnGap` handles the spacing she meant to pad manually.